An online furniture shop writes product descriptions from catalog photos. Its prototype called the Claude API and passed a web link for each photo. The production system will use the Messages API on Amazon Bedrock, and the developer wants to know whether the links can stay.

They can't. Vision, Claude's image input, works with all models through the Messages API on Amazon Bedrock, but base64 is the only accepted image source there. URL sources are unavailable, and so are `file_id` references from the Files API, which lets a file be uploaded once and referenced many times.

The shop's backend needs to download each photo itself, encode the bytes as base64, and embed that data in the `image` content block of the request. Each image must stay within Bedrock's 5 MB limit, measured base64-encoded.